The Slack conversation recorded for a Claude Tag session in the Compliance API can shift or disappear during the session's life without any change to `updated_at`. Its absence proves little. No conversation may have been recorded, the list may not be narrowed to the products it serves (which blanks it for all sessions), `product_surface` may be something other than `claude_tag`, or the response may come from the messages endpoint, which never fills it in. All of these give a null `slack` object, a field of the sessions in `GET /v1/compliance/apps/sessions/remote`.